**Turn on: re-enabling a disabled Claude Desktop configuration**

**Turn on** is the button in the banner at **Organization settings > Desktop 3P > Connection** that starts serving a disabled Claude Desktop configuration to users' apps again. The Admin API offers the same result: write the `desktop_config` document with `status` set to `active`. Users who clicked **Restart** on the **Restart required** prompt while the configuration was disabled then need to sign in again.